Hana's support-desk application captures a customer's shared screen, and she wants a small indicator showing agents whether images are flowing. The Zoom Video SDK gives her a signal for this through `onRawDataStatusChanged(RawDataStatus status)`, a callback of `IZoomVideoSDKRawDataPipeDelegate`, the interface that receives raw share frames. The status is `RawData_On` when the share raw data stream has started and `RawData_Off` when it has stopped.

The Zoom plugin's Windows screen-share guide, in the `anthropics/knowledge-work-plugins` repository, handles both values with a switch:

```cpp
void onRawDataStatusChanged(RawDataStatus status) override {
    switch (status) {
        case RawData_On:
            // Share raw data stream started
            break;
        case RawData_Off:
            // Share raw data stream stopped
            break;
    }
}
```

Hana turns her indicator on in the first case and off in the second.